# How to read Anthropic's SWE-bench Pro figures for Claude models

SWE-bench Pro is a public benchmark from Scale AI that tests AI agents on long-horizon software engineering tasks. Anthropic uses internal runs of it to compare cost and score across Claude models and settings on the Claude Platform. Four properties of those runs determine what the numbers mean.

**The problem set.** Anthropic measures on a subset of 482 problems, chosen because they work with its evaluation harness. A score from this subset cannot be lined up against the public leaderboard. The SWE-bench Pro results in the Claude Opus 5.5 system card are also a separate measurement, produced at `max` effort on a different problem set.

**The smaller count.** Comparisons involving Claude Opus 5.5 and Claude Sonnet 5.5 cover 478 of the 482 problems. Their runs used a benchmark version whose grading containers reach only internal package mirrors. That version drops one problem because its test needs a live website, and the reference solution fails on three others.

**The pricing.** Costs follow the way a customer's organization is metered. For each request, the prior prompt is priced as a cache read and the new tokens as a 5-minute cache write. The token counts come from the runs' own usage records and were checked against a customer ledger.

**Recall from training.** Because the benchmark is public, models can reproduce parts of its tasks from training, and a model judge found strong signs of this on some problems. Anthropic recounted its comparisons with those problems removed. Each comparison pointed the same way as before, and ties remained ties. Score gaps shifted by under 2 points, and no cost ratio moved by more than 11% of its value. An effect of recall is still possible, since models might have seen the unflagged problems as well.